**Troubleshooting: the combinations stage of a Claude API latency search costs more than the budget left**

*Symptom.* A measured latency search, which compares speed changes to a Claude API workload on an eval, has reached the stage of testing combinations (sets of changes switched on together). The remaining measuring budget can't cover them all.

*Cause.* The number of runs is combinations times configurations, where a configuration is one model, effort and thinking setting. Every combination runs on every configuration carried forward, because a change measured on one Claude model gives only an estimate for another.

*First check: is each change entitled to be there?* Review the status that each one earned when measured alone against the current setup.

- A "kept" change shortened the wait on the chosen metric. If it is a limit, quality held, and its record gives the number of tasks it ended and the new worst case. Those that cost quality or money are trades, and each trade adds a combination of its own.
- A "can't tell" change had seconds within the noise, or quality within the noise of the quality bar. It remains a candidate where its point estimate is favorable.

*Fix, in order.*

1. Cut changes first. Hold on to those with the largest measured effects, and to any that moved the second wait, the wait tracked alongside the chosen one.
2. If the plan is still too large, cut configurations. Keep the best one for each of the search's two results: the fastest at no more than today's cost per task, and the fastest within the cost limit.

The money held back for the final re-run stays untouched, since the plan is cut before that reserve is.